The per-organization destination limit in Claude Platform's OpenTelemetry export is 10. A destination is the configuration that tells the Claude API which OTLP endpoint should receive spans and how to authenticate with it. The count includes every destination in the organization, whether it is enabled or disabled. A destination that an admin switched off, or that the API disabled after a `3xx` redirect or 24 hours of failed deliveries, still occupies one of the 10 slots.